**Decision guide: does your Claude model say too much or too little?**

Start from the general baseline. Relative to earlier generations, Claude's latest models are more direct and grounded, reporting progress in facts where older models might have celebrated. They read as more conversational and less machine-like, and they are less verbose, sometimes dropping detailed summaries unless prompted. Some models differ from that baseline, so the right prompt change on the Claude API depends on which model you call.

**If final answers are too long and the model is Claude Opus 5:** write a direct request for concise responses into the prompt. Long user-facing replies can be this model's default. Turning down the effort setting is the wrong tool here, because it does not shorten them reliably.

**If users wait through long tool-calling turns with little news and the model is Claude Fable 5.1:** inspect the prompt first. Sparse progress updates, the brief notes that tell a user what is happening, are a tendency of this model in such turns. Remove whatever instruction restrains them, and after that add an explicit request for them.

**If the silence begins at the very start and the model is Claude Fable 5.2:** ask for two things. One is an opening line, since this model might make its first tool call without saying what it intends. The other is regular updates, since it sometimes writes few of them over a long run of tool calls.

| Model | Departure from the baseline | Prompt change |
| --- | --- | --- |
| Claude Opus 5 | Replies can run long | Ask for conciseness |
| Claude Fable 5.1 | Few updates in long tool turns | Clear blocking rules, then ask |
| Claude Fable 5.2 | May start silently; sometimes few updates | Ask for an opener and regular updates |